`CreateCustomizedUIMgr` is a global function of the Zoom Meeting SDK for Windows that creates the Custom UI manager, `ICustomizedUIMgr`. Calling `SetEvent` on the manager with a listener registers the app for destroy notifications. The Custom UI headers live in the `customized_ui/` folder, and the Zoom plugin's example in Anthropic's knowledge-work-plugins repository includes four of them:

```cpp
#include <customized_ui/zoom_customized_ui.h>
#include <customized_ui/customized_ui_mgr.h>
#include <customized_ui/customized_video_container.h>
#include <customized_ui/customized_share_render.h>

ICustomizedUIMgr* pCustomUIMgr = nullptr;
SDKError err = CreateCustomizedUIMgr(&pCustomUIMgr);
pCustomUIMgr->SetEvent(&myUIMgrEventListener);
```